A 1,200-page PDF manual cannot be attached in Claude, because 1000 pages is the maximum length for an uploaded PDF. An attempt to add anything longer fails, and the user sees an error that reads "Uploaded file is too large". Although the wording mentions size, the page count of a PDF is enough to produce it.